Claude Tag, which puts Claude in chat tools like Slack, handles flagged items in two stages in Anthropic's marketing legal review channel. When a marketing asset raises flags, it lists them with specific instructions on how to address them and works directly with the requester to do so. For remaining issues that need legal sign-off, it tags the appropriate product counsel, who can quickly review the flagged statements. Anthropic described the process in an August 28, 2026 post.